**Can I just tell Claude to update my Cowork project's settings?**

*Rather than opening settings, can I type "change the project instructions" or "use a different model" in the project's chat?*

Yes, if your organization deploys Claude Desktop with its own model provider and has turned on the project coordinator. In the project's chat you can ask Claude to change the project's instructions (the standing guidance applied to every session) or the model that new threads start with. A model change reaches further than new threads: open threads that follow that model switch too.

Unless Auto mode is on, Claude shows you each change and saves it once you allow it. Claude won't pick a model that Claude Desktop knows can't run Auto mode, such as Claude Haiku 4.5.